**I've inherited our Claude Code setup, and everyone is held at a pinned version behind the company's LLM gateway. A new release is out and people keep asking for it. Can I just bump the pin?**

Do two things first. Read the changelog entry for the new Claude Code release, and test that release against your gateway. The pin, set with `requiredMaximumVersion` or, for organizations that ship Claude Code through their own channel, `DISABLE_UPDATES`, exists because a release can change behavior for developers while the gateway configuration stays identical. During the test, look for `400` errors that name a new field. Also check the changes that raise no error: feature-flag defaults, model capability assumptions, and the default model and aliases. Raise the pin after that.